# Claude Science messages and what they call for: questions and answers

These answers cover Claude Science (beta), which is turned on inside Claude and works through plugins.

**I tried to add the plugins, and the setup window never opened. What now?**
Reload the page and try again. A notice that Claude Science couldn't be turned on has the same remedy.

**What does "Claude Science needs to be set up first" ask of me?**
Two steps, in order: reload the page, then add Claude Science at claude.ai/science.

**How do I follow up on "Some plugins couldn't be added"?**
Go to claude.ai/science and check which plugins are on.

**What about "A plugin can't currently be added here"?**
Open Claude on your computer.

**Claude says that some of Claude Science isn't available in this chat. What should I do?**
Start a new chat, and make sure it isn't Incognito. Incognito chats don't let Claude create files or run code, so switching to a regular chat is also worth trying whenever Claude answers without the plugins.

**Claude can't find the code for a figure that I moved from the Claude Science desktop app. Can I get it back?**
Some figures may lack their scripts if the work was added on or before December 16, 2026. The scripts can be added unless the project has since been shared, upgraded, or archived. Quit the Claude Science app, reload claude.ai/move-claude-science, and add the work again. In a new chat in the project, ask Claude to use the figure's saved script in "How this was made - more.txt".